The admin role in your Anthropic organization is required to set up Workload Identity Federation for the Claude API. Setup also needs an identity provider that supports OpenID Connect (OIDC) and has a reachable JWKS endpoint, where Anthropic fetches the public keys for verifying JWT signatures. For air-gapped clusters, a JWKS document that you can paste takes the endpoint's place. Finally, the workload itself must be able to obtain an identity token from that provider.